The `for` loop at the heart of manual tool use in the Claude Go SDK repeats a fixed sequence. It sends the request, stores the reply, prints text, handles the stop reason, and only afterwards runs tools and returns their results.

```go
for {
    resp, err := client.Messages.New(context.Background(), anthropic.MessageNewParams{
        Model: "claude-opus-5-6", MaxTokens: 16000, Messages: messages, Tools: tools,
    })
    if err != nil {
        log.Fatal(err)
    }
    messages = append(messages, resp.ToParam())
    // print text blocks
    // continue on anthropic.StopReasonPauseTurn
    // break unless anthropic.StopReasonToolUse
    // run tool calls, collect toolResults
    messages = append(messages, anthropic.NewUserMessage(toolResults...))
}
```

Async tools follow a different manual loop from this one.